**Ballpark, how far apart are `low` and `max` effort in output tokens on Claude Opus 5.5?**

Hundreds versus thousands, in one measured case. Effort sets how many tokens Claude spends on a response, and Anthropic sent one prompt (a recommendation in under 200 words) at each level. The output token ranges from three runs on Claude Opus 5.5 were:

| Level | Output tokens |
| --- | --- |
| `low` | 468–495 |
| `medium` | 540–569 |
| `high` | 450–578 |
| `xhigh` | 655–722 |
| `max` | 3,352–6,835 |

The first four levels stayed between 450 and 722 tokens, and `max` jumped past 3,000. Treat these as an illustration only. Your own counts depend on the prompt and the model, so measure with real requests from your app.